**I just clicked Launch Claude Tag. How do I know it works, and do I have to test everything?**

You verify Claude Tag, which is Claude working in your team's Slack channels on Team and Enterprise plans, from inside Slack. Use a channel you added Claude to at launch, or any other channel of the workspace you paired.

There are three checks, and only one applies to everyone. Right after launch, confirm that Claude responds when you mention it. The other two depend on what you connected. Run the connected-tool check if you gave Claude its own account in a tool such as an issue tracker, and run the GitHub check if you connected GitHub. An organization that has connected nothing yet needs only the response check.